**Q: My uploaded lesson mentions OpenSciEd on the first page. I think that's enough for the Claude for Teachers differentiation skill to treat it as my curriculum, without my saying so. Am I right?**

You are. The `k12-lesson-differentiation` skill treats a curriculum as confirmed in either of two cases: the teacher explicitly names it, or the uploaded lesson references it. The upload counts as implicit confirmation, so you don't need to repeat the name in chat.

The skill detects two curricula, Illustrative Mathematics and OpenSciEd. Once one is confirmed, the teacher plan, which is the differentiation plan written for you rather than your students, uses that curriculum's discourse language and structures.